Job seekers using a cover-letter builder sometimes end up with two paragraphs and then nothing. The Rust developer assumed that a reply from Claude that broke off partway would be attempted again automatically, and so wrote no handling for it.

That assumption doesn't hold. The Claude API Rust SDK does not retry a stream after it starts. In the usual read loop, the `?` on `try_next()` hands the error to the calling function:

```rust
let mut stream = client.messages().create_stream(params).accumulate().await?;
while let Some(event) = stream.try_next().await? {
    if let Some(text) = event.text_delta() {
        print!("{text}");
    }
}
```

What happens next is up to the application, such as clearing the partial letter and calling `create_stream()` again. If the interruption is an API error in the middle of the stream, it appears as `anthropic::StreamError::Event`, which has a `kind()` method.